**Can a self-hosted Claude Code session hold off until my HTTP MCP server is connected?**

It can, for a limited time. In self-hosted environments (public beta, Team and Enterprise plans), HTTP and SSE MCP servers normally connect in the background. Before the session first takes its tool list, it waits up to 5 seconds by default in two cases:

- An HTTP or SSE server's entry sets `alwaysLoad: true`, which makes the session wait for that server.
- The runner's environment sets `MCP_CONNECTION_NONBLOCKING=0`, which makes the session wait for all servers.

To change the 5-second default, set `MCP_CONNECT_TIMEOUT_MS`. The cost is that the session initializes more slowly while it waits. A server that still misses the wait has its tools arrive later.